**Where does GitHub auth go in a Managed Agents setup?**

*My instinct is to put all the GitHub config, credentials included, on the agent definition. Is that how Claude Managed Agents does it in Python?*

No. The work is split over two beta SDK calls. `client.beta.agents.create` declares the GitHub MCP server and tools and carries no auth. `client.beta.sessions.create` then attaches the vault holding the GitHub MCP OAuth credential and mounts the repository.

```python
import os

agent = client.beta.agents.create(
    name="GitHub Agent",
    model="claude-opus-5-6",
    mcp_servers=[{"type": "url", "name": "github",
                  "url": "https://api.githubcopilot.com/mcp/"}],
    tools=[
        {
            "type": "agent_toolset_20260401",
            "default_config": {"enabled": True, "permission_policy": {"type": "auto"}},
            "configs": [
                {"name": "web_fetch", "enabled": False},
                {"name": "web_search", "enabled": False},
            ],
        },
        {"type": "mcp_toolset", "mcp_server_name": "github"},
    ],
)

session = client.beta.sessions.create(
    agent=agent.id,
    environment_id=env_id,
    vault_ids=[vault_id],
    resources=[{
        "type": "github_repository",
        "url": "https://github.com/owner/repo",
        "authorization_token": os.environ["GITHUB_TOKEN"],
        "checkout": {"type": "branch", "name": "main"},
    }],
)
```

Every session also needs an `environment_id`, which points to a reusable container configuration template.